With a message thread active on the Claude API, later calls upload only new messages, but the model still reads the whole conversation and the thread itself caches nothing. Prompt caching, which spares the model from reprocessing a repeated prefix, therefore stays in use. A fair test measures the thread on top of caching: the threaded version and the unthreaded version both run with caching turned on.